**Q: If I forget to change the host in a cURL sample, the worst case is a failed call, isn't it? We run Claude Managed Agents self-hosted.**

The cost is higher than that. A sample that still targets `https://api.anthropic.com` sends your credential to Anthropic instead of to your own server.

Before running a sample against a self-hosted server, point your client at that server and put `$ANTHROPIC_BASE_URL` wherever `https://api.anthropic.com` appears. Archiving and deleting sessions are typical moments for this slip. It's the first step in safely deleting a session that uses a memory store, ahead of waiting for the session to stop `running`, copying files, archiving, and deleting 2 minutes later.